**Our escalation contact changed. I'm assuming Claude's Product Legal plugin lets me update that without redoing the whole setup interview?**

Yes, that is the purpose of the customize skill in the Product Legal plugin. It gives guided customization of your product counsel practice profile, and it lets you change one thing without re-running the whole cold-start interview, which is the setup step that connects to your launch tracker, reads past reviews and learns your risk calibration. Escalation contacts are among the things customize can adjust, and so is the risk calibration itself.